`user.define_outcome`, the Claude Managed Agents (beta) event that sets a rubric-graded goal, still applies to some requests within a stream. If an agent handles many incoming requests and one of them becomes its own deliverable, that request gets an outcome in its session. A PR per issue is the typical example. A reply or a short answer does not count as a deliverable and gets no outcome.